**Migrating one feature at a time in the email agent demo**

An existing implementation of the email agent demo from `anthropics/claude-agent-sdk-demos` does not have to move everything to the proposed UI state system at once. A developer could migrate package tracking first and leave other features for later. This is possible because UI state, the stored data behind custom React components, comes into play only where code explicitly accesses it. The demo's UI State and Components Specification names these two properties gradual adoption and opt-in.